Before a list of prospects is sent to FINNY from Claude, the user gets a preview that separates the rows FINNY can use from the rows it can't. The upload waits for the user's approval, and no prospects go to FINNY without it. This preview-then-approve sequence is how the Claude marketplace listing describes prospect uploads through the FINNY connector.